`anthropic.SkillParams` specifies one Agent Skill in the Anthropic Go SDK. For an Anthropic-provided skill, set `Type` to `anthropic.SkillParamsTypeAnthropic`, `SkillID` to the skill's id, and `Version` with `anthropic.String`. The entry below selects the `"latest"` version of `"pptx"`, which suits a Messages API prompt such as "Create a 3-slide presentation on X".

```go
skills := []anthropic.SkillParams{
    {Type: anthropic.SkillParamsTypeAnthropic, SkillID: "pptx", Version: anthropic.String("latest")},
}
```